**New to writing Claude Code mods. My pane opens but it's blank. Where do I even look?**

An empty pane or band, or one showing Claude Code's usual content, means the tree your `ui.render` hook returned failed validation. Look in the transcript or debug log for a `hook skipped` line with your mod's name and the reason, like this one for a `Box` in a pane:

```text
first-mod: ui.render hook skipped: returned the wrong shape (a tree Pane refuses: Box prop "flexDirection" must be one of row, column, row-reverse, column-reverse)
```

Correct whatever the reason names. If it's truncated, start with `claude --debug` and search the log for `a hook returned a tree that does not validate` to read the remainder. A line like `ui.render (Pane) refused:` is a different case.